**400 error: "`resources` are not supported with self-hosted environments"**

A Claude Managed Agents (beta) request can return a 400 with this text: "Environment env_... is a self-hosted environment. `resources` are not supported with self-hosted environments." It appears when you attach a `file` or `github_repository` resource to a session whose environment has `config.type: "self_hosted"`, meaning tools run in your own container. Despite the broad wording, one resource type does get through on these environments: `memory_store`.